**Reading a round's row as a prediction**

Every round of the claude-api skill's `/claude-api hillclimb` loop changes something in a Claude app, reruns a fixed eval and records the outcome in two places. The status table gives the round one row: scores, seconds per turn, output tokens, tool calls and cost. The HTML report, rebuilt each round next to that table, lets a reader explore the same results visually.

A change implies a forecast about its row. An edit meant to shorten answers predicts a drop in output tokens. A new rule about when to search predicts a shift in tool calls. Before the report is shared, the row is tested against that forecast in the status table and, where the full viewer (`build-report.mjs`) is in use, in its Summary tab as well. Three questions apply to each metric and perf column:

| Question | Failing example |
|---|---|
| Is it present? | The latency column is empty because rows lack `latency_s`. |
| Is it plausible? | Cost reads `$0.00`, or latency reads `0.0s`. |
| Does it fit the change? | Output tokens are unchanged after the shortening edit. |

All three failures are classed as runner bugs and none counts as a finding. The zero values are the easiest to misread, because a team that is trying to cut cost or latency may take them for success. Inspecting the rows of `results.jsonl` helps here: if `usage` or `latency_s` is missing, the figures built on those fields have nothing behind them, and the runner needs fixing before the round is reported.